**We mount a couple of our own files into the containers and maintain a custom Compose file. Will those carry over untouched when self-hosted Claude Managed Agents goes from 0.15.0 to the current release?**

Don't count on it. On Docker Compose, an upgrade from 0.15.0 or earlier requires you to update the earlier Compose paths if you use your own Compose files or mounted files. Skip that and the new stack doesn't find your files.

Review both kinds of customization: the Compose files that you wrote and each file that you mount. While you're editing, remember that releases after 0.15.0 rename `cma-onprem` to `cma-server`, so scripts, imports, and alerts that name a command or an SDK helper package need an update as well.